Compliance API statuses 502, 503, 504 and 529, along with any 500 that has no `x-should-retry: false` header, are transient and are retried with exponential backoff, starting at 1 second and doubling up to 60 seconds. Four kinds of 503 are exceptions:

- Certain local session 503s, which depend on an organization's settings or encryption key rather than on load.
- A 503 with `error.details.error_code` `deletion_not_run` that carries `x-should-retry: false`.
- A 503 with code `organization_data_location_unknown`.
- A Security posture 503, which can keep recurring for one organization.